# Administrator briefing: Claude Code 2.1.323 for managed and self-hosted deployments

Teams that use managed settings or self-hosted runners should review four changes from the November 12, 2026 release.

## 1. Feed `policyHelper` from the right place

A `policyHelper` defined in managed settings stopped taking environment variables from user settings files and from files passed with `--settings`. Move anything it needs into the managed `env` or into the shell that launches Claude Code.

## 2. Untrusted repositories lost two powers

On self-hosted runners started with `--trust-workspace false`, and in VS Code sessions in an untrusted folder, the repository's settings were barred from disabling the user's hooks and from turning plugins on or off.

## 3. Recheck runner exit codes and paused sessions

An on-demand runner whose work order was superseded went back to exiting with code 1. Versions 2.1.321 and 2.1.322 had used 0, so any script written against those two versions needs another look.

A second runner change concerns waiting sessions. When a session sits at a connector's approval prompt or sign-in inside a running tool and reaches the idle or lifetime limit, it is released as paused. An answer that arrives late resumes the session from a fresh clone.

## 4. Internal commands carry fewer credentials

Claude Code's own ripgrep and most of its internal git commands were changed to run without most of its sign-in tokens and API keys. A credential helper or hook that runs under such a git command no longer finds them, so audit any helper that relied on reading those values.